**Q: How does the review step in Claude Ship actually work? Does it just post whatever it notices?**

The review step is done by Code Review, one of Claude Ship's components, and its findings go through several stages before anyone sees them. Code Review examines a pull request in depth against the codebase, looking through multiple lenses. It gathers its findings, adversarially verifies them, sorts them into categories, and then posts them on the pull request. Teams also decide which level of review to use. Each repository can be set to one of three review levels: Quick, Standard, or Deep. Because the setting is per repository, one repository could run at Deep while another runs at Quick.